`failed.error().error()` is how the Anthropic Java SDK exposes the error of a Claude Message Batches API request that errored. The two nested calls sit inside the `ifPresent` lambda of `response.result().errored()`. Expiry is a separate outcome, reported by `response.result().expired()`, and such a request has to be resubmitted.

```java
String id = response.customId();
response.result().errored().ifPresent(failed ->
    System.out.println(id + ": " + failed.error().error()));
response.result().expired().ifPresent(expired ->
    System.out.println(id + ": expired - resubmit"));
```